Luca, a financial analyst, passed a brainstorming conversation with Claude to a teammate yesterday without trouble. Today he can't do the same with a conversation in which Claude ran code and built a forecast workbook.

The two chats differ in one respect. In the unified Claude experience on Team plans, a chat moves into a cloud environment when a task needs to run code or work with files, and the forecast chat did that. A chat that has used its cloud environment can be shared only when two organization settings are both on: Share chats and Share cloud sessions.

Both are in Organization settings > Data and privacy. Having Share chats on alone isn't enough for the forecast chat, so Luca asks an owner to check that Share cloud sessions is on as well.